**Forum thread: should a growing shop move its Claude ticket router off a schedule?**

**Question.** We sell bicycle parts online. Our routing service fetches new support tickets on a timer, has Claude classify the intent of each one, and routes them. Ticket volume is climbing. Did we choose the wrong design?

**Answer.** You built what is called a pull-based integration: your code retrieves the latest tickets on a given schedule and routes them when it pulls them. It is the easier of the two approaches to implement, so starting there was reasonable. Its weak point is the timer. Set the frequency too high and you might waste calls to the ticket system; set it too low and routing might become overly slow.

The alternative is push-based integration. There, the ticket system sends a webhook event (a notification delivered to an endpoint you run) to your routing service, and the service classifies the intent and routes the ticket. Since growth is your concern, note that push-based is the more web-scalable approach. The price is that you need to expose a public endpoint for those events to reach.

Before you plan a move, check one thing: the choice depends on which APIs your support ticketing system provides. Find out whether yours can send webhook events to an outside service. If it can, weigh the scalability advantage against running a public endpoint. If it only lets you retrieve tickets, stay with scheduled pulls and put your effort into choosing the frequency.

**Reply from the asker.** Ours offers both, so we are now deciding whether we are ready to expose an endpoint.